**Q: Haiku 4.5 vanished from my model menu on my Pro plan. What happened?**

Anthropic replaced it. In a Claude changelog entry dated Oct 29, 2026, the company announced that Claude Haiku 5.5 replaces Claude Haiku 4.5 in the model selector, which is the menu where you choose which Claude model to use. Haiku 4.5 left that selector the same day for users on the Free, Pro, and Max plans, which are Claude's individual account plans. Since Pro is one of those three, the missing entry in your menu matches the announced change, and Haiku 5.5 is the model that took its place.